Oskar's sandboxed commands die instantly whenever he uses Git Bash as the shell, and he cannot find any crash record in Windows. Plain git commands run without trouble.

He has met a known limitation of the experimental MXC backend in the Anthropic Sandbox Runtime (srt), which runs commands in an MXC BaseContainer. Anything built on the MSYS2 runtime (`msys-2.0.dll`) crashes at startup with `0xC0000005` inside a BaseContainer, and Windows writes no crash record for it, which explains his empty search.

The crash affects Git Bash (`bash.exe`, `sh.exe`), the Unix tools in Git for Windows' `usr\bin`, and git hooks or aliases that run through `sh`. Native `git.exe` works. The fix for Oskar is to use cmd or PowerShell as the shell with this backend, bearing in mind that hooks and aliases that go through `sh` will still fail.